# Missing, locked, or reset: reading the Inference hooks settings page

Some controls for Inference hooks, the Claude Enterprise feature that asks your AI security server for allow or deny verdicts, depend on other controls or on your plan. Match what you see to its cause.

**No file settings appear.** Organizations on a HIPAA-ready Enterprise plan, and a few other organization types, can't use file checks (beta). They also can't turn off **Check prompts and tool calls**. Moving to that plan removes existing file checks, and the page gives no notice.

**Validate tool calls shows off and won't move.** **Check prompts and tool calls** is off. Once that is on, tool calls in Claude's responses can wait for a verdict before running, provided **Enforce verdicts** is also on.

**Send file content can't be turned on.** It requires **Check files**. The switch, off by default, adds the whole file to file frames (the requests describing uploads) where the upload route can send it, possibly with parts the app doesn't show. Enable it only if your server needs the bytes and accepts request bodies up to 64 MiB, or lower **Largest file size (MB)** so that frames fit.

**Send file content turned itself off.** Someone turned **Check files** off, which disables both. Turning **Check files** on again leaves **Send file content** off until you enable it.

**The prompt timeout isn't where expected.** **Prompt verdict timeout (ms)** sits under **Check prompts and tool calls**, or under **Failure handling** on pages without that switch. It stays editable with the switch off, because **Test connection** and circuit breaker recovery checks use it. Within 1 to 10,000ms (default 5,000ms), pick the lowest value your server reliably meets: the budget spans the entire exchange, and a slower verdict counts as an unreachable server.